Two developers at a pub-quiz company used to trade question-writing prompts by experimenting in the Claude Console and passing results back and forth. Since the workspace moved to the company's own encryption key, one of them can neither send her latest experiment to her colleague nor look back at this morning's attempts.

Nothing is broken. In a workspace that uses customer-managed encryption keys (CMEK), the Playground in the Claude Console has **History** and **Share** turned off. New prompts and responses also aren't saved in the browser.

The practical adjustment is to copy any prompt or response worth keeping out of the Playground while it is still on screen, for example into the team's repository, and exchange it from there.